**Q: An MCP prompt is just one text string that the server stores, right?**

Not quite. In MCP (Model Context Protocol), a prompt defines a set of user and assistant messages that the client can use. That makes it closer to a prepared conversation than to a lone string, since it can include messages in both roles.

The client side reflects this. When a Python MCP client calls `await self.session().get_prompt(prompt_name, args)`, it reads `result.messages` from the response, and those messages form a conversation that can be fed directly into Claude. The content is also not fixed: the server's prompt function receives the client's arguments and uses them to customize the messages on request.